**On-call runbook: Linked billing refusals and where each one surfaces**

*Applies to:* services that call the Claude API with Linked billing (beta), the Claude Platform OAuth feature that lets an app mark individual requests for a linked customer's Claude organization to pay. The mark is made through the `billing_policy` field.

Two unsupported uses produce refusals in different places, so they need separate alerts.

| Alert | Where to look | Signal |
| --- | --- | --- |
| A | The API's response to the request | Status 400 |
| B | One request's result inside a message batch | `errored`, with `invalid_request_error` |

**Alert A**

1. Check whether the request was marked for the customer.
2. Check whether it uses billable code execution features.
3. If both are true, that pairing explains the 400. A customer-billed request can't use those features.
4. Resend the request as one that our organization pays for.

**Alert B**

1. Read the per-request results. This refusal is recorded on the individual request.
2. For each `errored` result of type `invalid_request_error`, look up the original request and see whether it was marked for a customer. Message Batches can't bill customers, and any request so marked ends this way.
3. Resubmit it with our organization as payer. Either set `bill_to` to `self`, which names the app's own organization, or remove `billing_policy` from the batch request. Both are billed to us as usual.

**Escalate instead of resending** if Anthropic has limited the organization to billing customers. Under that limit, model requests that don't bill a linked user profile are refused with `linked_billing_required`. Questions about the limit go to Anthropic support or the account team.